Being the human in the loop comes down to three things a person does, according to the AI Fluency for Students course on Claude Academy. You decide what to ask the AI. You evaluate whether the outputs it gives you make sense. You bring your values to every interaction. Lesson 5 of the course presents these as the meaning of the role.